Weeks after Anthropic's approval, a chip design firm's documentation helper on Claude Platform on AWS still can't call certain models without retention. The tool is for employees only, but the organization's use has never been set.

That missing setting is the thing to fix. On Claude Platform on AWS and on Claude Models on Google Cloud (Anthropic managed), an eligible organization of a company approved through the Enterprise Frontier Safeguards (EFS, in beta) application gets the data retention exemption once it is set to internal use. The Verification Portal doesn't ask about use on these platforms, so the firm asks its account team or contacts support to set it.

The exemption lets an organization that already has Legacy zero data retention (Legacy ZDR) use supported Covered Models, which otherwise require data retention. It doesn't turn Legacy ZDR on or cover organizations with HIPAA readiness turned on.